Staring at a blank file is slowing down a developer who wants a Claude agent for a board-game café's rules questions. She would rather adapt a working Terraform sample than write every block from nothing.

The GitHub repository of the Anthropic Terraform provider (beta), `anthropics/terraform-provider-anthropic`, has one at `examples/managed-agents/quickstart`. The provider's standard first configuration is based on it and contains three parts:

- an `anthropic_beta_environment` with limited networking, the cloud container where the agent's tools run
- an `anthropic_beta_agent` with web search and web fetch turned off
- outputs named `agent_id` and `environment_id`, the IDs that a session needs

She can change the names and the system prompt to suit the café. Because these are Managed Agents resources, her organization needs access to Claude Managed Agents before she applies them.